Web fetch and web search are configured separately in the Claude Managed Agents agent toolset, so dropping both takes two entries. A Go developer on the beta API keeps the toolset in the agent's tool list, then builds one `anthropic.BetaManagedAgentsWebFetchToolConfigParams` and one `anthropic.BetaManagedAgentsWebSearchToolConfigParams`, setting `Enabled` to `anthropic.Bool(false)` in each. Pointers to them go under the variants `OfWebFetch` and `OfWebSearch`, and the resulting slice is assigned to the toolset's `Configs` field.

```go
noWeb := []anthropic.BetaManagedAgentsAgentToolConfigParamsUnion{
    {OfWebFetch: &anthropic.BetaManagedAgentsWebFetchToolConfigParams{Enabled: anthropic.Bool(false)}},
    {OfWebSearch: &anthropic.BetaManagedAgentsWebSearchToolConfigParams{Enabled: anthropic.Bool(false)}},
}
toolset := &anthropic.BetaManagedAgentsAgentToolset20260401Params{Configs: noWeb}
```